**Q: One of my clients refuses to sell an old stock position, and another screens out certain industries. Where do limits like that show up in the Claude for Financial Advisors rebalance memo?**

They belong in Client Restrictions Honored, part 6 of the Rebalance Rationale Memo template in Anthropic's Claude for Financial Advisors plugin. That part lists the restrictions that apply to the client. The template names ESG (environmental, social and governance) screens, concentrated or legacy positions, and lockups, and it adds "other", so the list is open to further kinds. When the client has no restrictions, the template calls for the words "none on file".